**Q: New to Azure here. What exactly do I have to create on the Microsoft Foundry side so Claude Code has something to talk to?**

You need one resource and a set of model deployments:

1. Open the Microsoft Foundry portal at https://ai.azure.com/.
2. Create a new resource and write down its name.
3. Create deployments for the Claude models: Claude Opus, Claude Sonnet and Claude Haiku.

Keep a record of the name you give each deployment, because those deployment names are what you later set as Claude Code's model variables. The resource name gets used as well, in `ANTHROPIC_FOUNDRY_RESOURCE`. Creating these items takes RBAC (role-based access control) permissions for Microsoft Foundry resources and deployments.